Firmware for a smart aquarium controller talks to Claude over plain HTTP with no SDK. While annotating the outgoing calls, its developer wants to note which URL path the data handling terms for schema-enforced function arguments are attached to.

The path is `/v1/messages`, the Messages API. The feature is strict tool use, turned on with `strict: true` in a tool definition, and two terms apply to it on that endpoint. Eligibility for zero data retention is qualified: restrictions apply to Covered Models, prompts and Claude's outputs are not stored, and the JSON schema is cached for up to 24 hours since last use. Strict tool use is also HIPAA eligible there, provided that JSON schema definitions contain no protected health information (PHI). The annotation for the controller's strict `set_temperature` tool therefore belongs beside its `/v1/messages` call.